**I was browsing the Claude marketplace and came across the Tines plugin. I assumed it's just one ready-made server with a fixed set of tools that I switch on. Have I got that right?**

No, the listing describes something different. According to its page in the Claude marketplace, the Tines plugin is about building your own MCP servers, in the listing's words to "Build custom MCP servers securely in Tines." The emphasis is on custom servers that you put together yourself, with Tines as the place where the building happens. The same listing says you connect templates, send-to-story workflows and custom tools, then make them accessible to external MCP clients.